**Q: This might be a silly question, but could Claude Code drop a note in Slack for me? And could it answer inside an existing thread instead of starting a new message?**

Both are possible with slack-mcp. That MCP server allows Claude in Claude Code to post Slack messages or to reply to specific threads. MCP, the Model Context Protocol, is how Claude Code connects to external services like Slack. One use for a Slack server is notifying your team when work is complete. To set it up, stop any running Claude Code session, add the server with `claude mcp add` (a name plus its start command), and restart Claude Code.